**Managed agent or manual loop**

A managed agent on Claude Platform is an agent loop that Anthropic runs on its own infrastructure. It fits work where the loop would run for minutes or even hours, span many tools, keep state, write files, or have to resume after a network hiccup. The alternative is a manual loop, written by hand with a while loop, stop reason handling and tool execution. That manual shape is right for many features, and it is the one to pick when you want full control.